Dmitri builds a Claude Code plugin on a Windows laptop. Out of habit he types backslashes into the manifest, and he also tries to reach a folder that sits one level above the plugin.

Neither is allowed. Every path in the component fields of `plugin.json` has to follow four rules. It must be relative, never absolute. It must begin with `./`, which marks it as relative to the plugin root. It cannot use `../` to navigate to a parent directory. It must use forward slashes, even on Windows.

By those rules `"./commands"` and `"./src/commands"` are valid. `"/Users/name/plugin/commands"` fails as an absolute path, `"commands"` lacks the `./` prefix, `"../shared/commands"` climbs to a parent, and `".\\commands"` uses a backslash. Dmitri moves the folder inside the plugin and writes:

```json
{
  "commands": "./src/commands"
}
```